**What can Terraform actually do with Claude Tag Bundles?**

It can attach them and read them, but it can't create them. The resource `anthropic_beta_claude_tag_bundle_target` manages a Bundle target, the link that attaches a Bundle to a Slack channel or workspace. The Bundle itself has no resource; you can create it in claude.ai.

Four data sources handle the reading:

- `anthropic_beta_claude_tag_bundle` reads a single Bundle.
- `anthropic_beta_claude_tag_bundles` lists the Bundles in your organization.
- `anthropic_beta_claude_tag_bundle_target` reads a single target.
- `anthropic_beta_claude_tag_bundle_targets` lists the targets of one Bundle.

All of these use the Claude Tag API, a beta that only Claude Enterprise organizations can access.